The `action` field in a hookify plugin rule's frontmatter decides what happens when the rule triggers. With `action: block`, the operation is prevented from executing. With `action: warn`, the rule's message is shown but the operation is allowed. The frontmatter below adds the field to an `rm -rf` rule so that it warns.

```markdown
---
name: warn-dangerous-rm
enabled: true
event: bash
pattern: rm\s+-rf
action: warn
---
```